**Q: I think I can skip the config file for Anthropic's HR Plugin and it'll just ask me for company details. Is that so, and where would the file go if I did make one?**

You're right: if the information isn't configured, Anthropic's HR Plugin asks for it interactively. To personalize the plugin in advance, create a file named `settings.local.json`. Its location depends on where you run the plugin. In Cowork, Anthropic's agentic desktop application, save it in any folder you've shared with Cowork via the folder picker, and the plugin finds it automatically. In Claude Code, save it at `human-resources/.claude/settings.local.json`.